**I assumed a partner-program tool like EULER would still make me open a dashboard to check commissions or deal status, even if it's connected to Claude. Is that right?**

Not according to EULER's listing in the Claude marketplace. The listing says the EULER plugin gives "instant actions and answers on deals, commissions, onboarding, and partner performance, no dashboard required." The claim has two halves worth noticing: it promises actions as well as answers, and it names four subjects, which are deals, commissions, onboarding and partner performance. The listing presents this as part of what EULER does overall, namely managing a partner program and accessing the Partner Data Lake with Claude.